The Note column holds context for each row of the options table, which a measured latency-optimization search on a Claude API workload produces with one row per lever (candidate change) looked at. It records two things. The first is the route by which the lever was measured. The second applies when the lever is a trade: Note states what that trade gives up. The ratio, quality and cost figures belong to the neighboring Result column.